**Skills in HIPAA-enabled Claude Enterprise organizations**

Skills are available to use in Claude Enterprise but are not covered under Anthropic's Business Associate Agreement (BAA). In organizations that have enabled HIPAA, the feature is off by default. An Owner can turn on **Skills** in **Organization settings > Plugins & skills**, in the "Policy" tab. Administrators who enable it are responsible for ensuring their workforce uses it in compliance with applicable legal obligations.